**I was told Claude Code always has to open a file before it can edit it. Today it edited one without reading it first. Did the rule change?**

It depends on the model. The Edit tool in Claude Code has a read-before-edit check, under which Claude reads the file in the current conversation before changing it. A read that was cut short with a `PARTIAL view` notice does not satisfy the check.

Claude Opus 4.6, Claude Haiku 4.5, and older models always require that read. Models newer than those can edit an unread file when two conditions hold: reading the file wouldn't need a permission prompt, and the Read tool is available. If either condition fails, the newer models need the read too.